**Q: How does Adalat AI's prototyping group work with Claude Code?**

Adalat AI's rapid prototyping arm is called the Zero-to-One Initiatives team. It staffs each initiative with a single engineer, who uses Claude Code as what Anthropic's case study calls a force multiplier. The team runs 3 to 4 parallel initiatives at once, and each delivers a fully functional product within 30 days. CTO Arghya Bhattacharya described the output as "Not mockups or wireframes, actual working products that we put in front of court users to get real feedback." He said the approach lets the team skip the intermediate step of showing designs, because users can play around with a living product and give concrete, grounded feedback.